**`github.com/anthropics/anthropic-cli/v2/cmd/ant`**

This is the Go package path for installing the `ant` CLI, the Claude API's command-line tool, from source. Doing so requires Go 1.26.11 or later:

```bash
go install github.com/anthropics/anthropic-cli/v2/cmd/ant@latest
```

The resulting binary is placed in `$(go env GOPATH)/bin`. If that directory is missing from your `PATH`, add it:

```bash
export PATH="$PATH:$(go env GOPATH)/bin"
```